Priya runs engineering at a logistics startup and keeps a private spreadsheet rating Model Context Protocol (MCP) libraries as "solid", "getting there" or "risky". She wonders whether the project has an official rating and who controls it.

It does. The MCP SDK tier system sorts SDKs into Tier 1 (Fully Supported), Tier 2 (Commitment to Full Support) and Tier 3 (Experimental). Priya can look up each SDK's current tier on the MCP SDKs page and retire her guesses.

The tiers were adopted by SEP-1730, a Specification Enhancement Proposal (SEP). Changing them takes a Process SEP. The MCP SDK Working Group operates the tiers, so that is the body behind the rating she sees beside each SDK.